The Messages API treats prompt caching as opt-in: a request asks for it with `cache_control`. That field has two possible positions. At the top level of the request it enables automatic caching, which applies the cache breakpoint to the last cacheable block. On individual content blocks it sets explicit cache breakpoints, giving fine-grained control over what gets cached. This Python SDK example uses the top-level position:

```python
client = anthropic.Anthropic()

response = client.messages.create(
    model="claude-opus-5-6",
    max_tokens=1024,
    cache_control={"type": "ephemeral"},
    system="You are an assistant that reviews poems and comments on meter and imagery.",
    messages=[
        {
            "role": "user",
            "content": "Discuss the imagery in 'Ozymandias'.",
        }
    ],
)
```